If the Claude Code chat panel in VS Code locks up partway through loading a conversation, reload the window. The same remedy works when the panel displays `Something went wrong` during the load. From extension version 2.1.301 onward, two failed loads of the conversation lead to a new chat being opened. The command that performs the reload is **Developer: Reload Window**, found in the Command Palette (`Cmd+Shift+P` on Mac, `Ctrl+Shift+P` on Windows and Linux).